Audit logs and System for Cross-domain Identity Management (SCIM) were two Claude Enterprise controls that Anthropic described as upcoming when it announced the plan on September 10, 2024. Audit logs trace system activities for security and compliance monitoring. SCIM automates user provisioning and access controls. For each of the two, Anthropic said at the time that it would be available in the coming weeks.